**Q: Checking my understanding of Claude workspace rate limits: there are two input-token limiters, and only one of them counts tokens read from the cache. Correct?**

Yes, for the two types you likely have in mind. In the Claude API's beta workspace rate limits, `input_tokens_per_minute` counts every input token, and cache reads (input tokens read from the cache) are included in that count. The other type, `input_tokens_per_minute_cache_aware`, does not count cache reads.

The difference shows up with cache-heavy traffic. A request whose input comes mostly from the cache counts in full toward an `input_tokens_per_minute` limit, while its cache reads add nothing toward an `input_tokens_per_minute_cache_aware` limit.